Selecting a line or paragraph in a browser page is the typical result of a triple left-click, which Anthropic's beta Messages API offers as the browser tool `triple_click`. Two related tools cover other click patterns: a double left-click is `double_click`, and a middle-click is `middle_click`. Whichever is used, the click lands either on an element identified by reference or at a coordinate in the viewport.